# Recipe: one handler for direct and programmatic tool calls

**Goal.** Run a custom tool with the same Python function whether Claude asked for it directly or a script asked for it. Scripts make such calls in programmatic tool calling, a Claude API feature in which Claude's code runs in a code execution container (tool version `code_execution_20260120` or later, on supported models such as `claude-opus-5-6`).

**Why one function is enough.** Both kinds of `tool_use` block have `type`, `id`, `name` and `input`. Only `caller`, which is present on every such block, tells them apart:

```json
{
  "type": "tool_use",
  "id": "toolu_def456",
  "name": "query_database",
  "input": { "sql": "<sql>" },
  "caller": {
    "type": "code_execution_20260120",
    "tool_id": "srvtoolu_abc123"
  }
}
```

A traditional call would show `"caller": {"type": "direct"}` instead.

**The handler.** Here `block` is the parsed JSON, and `handlers` is the application's own map from tool name to function.

```python
def handle(block, handlers):
    caller = block["caller"]
    if caller["type"] == "code_execution_20260120":
        origin = caller["tool_id"]
    else:
        origin = "direct"
    return origin, handlers[block["name"]](block["input"])
```

**Notes on the branches.**

- The comparison uses a fixed string on purpose. Responses tag code-made calls `code_execution_20260120` even if the request declared `code_execution_20260521`, so comparing with the requested version would miss them.
- The `tool_id` value is the `id` of the code execution `server_tool_use` block, which links the call to the run that produced it.
- The direct branch serves every tool, including those defined with `allowed_callers: ["code_execution_20260120"]`. That field governs how the tool is presented to Claude and is validated against `tool_choice`, but a direct call can still arrive. It is not a security boundary and should not be relied on as one.